Null contact details in a Claude Enterprise spend limit report are not proof that an account was deleted. An unavailable account also yields a null `name` and `email_address`, and a user who never set a name has a null `name`. The field that settles the question is `deleted`, true only when the account has been deleted. These fields belong to the `user_actor` object in the Claude API's List Effective Spend Limits, which Claude Console organizations cannot call.